Image-handling code for Messages API calls faces identical rules on the two Bedrock platforms that serve Claude: embed each picture as base64, keep the encoded picture within 5 MB, and respect a lower total request size. The deciding question is whether images must also go to Claude Managed Agents. If so, the platform that lists that support, for base64 sources only, is Amazon Bedrock. Its counterpart, Amazon Bedrock (bedrock-runtime), shows no Managed Agents entry for vision.